A university has a Claude for Education plan, and its courses run in Canvas LMS by Instructure. Priya, who manages the campus learning systems, keeps getting asked by faculty whether Claude can be connected to Canvas instead of living in a separate browser tab. The feature she needs is the Claude LTI, an LTI 1.3 integration that links Claude for Education to Canvas.

The setup steps are written for two groups: Claude for Education administrators and Learning Management System (LMS) administrators. Part of the work happens in Canvas, where someone signs in as an administrator, and part happens in Claude for Education organization settings, again with an administrator sign-in. Priya therefore needs administrator access on both sides, or a colleague who holds the side she lacks.